**Q: A colleague told me Jamf doubled its license count early in its Claude rollout. Is that true, and were people building anything or only chatting with it?**

A: Your colleague is right. According to Anthropic's case study, Jamf, which manages and secures Apple devices, expanded from 1,000 to 2,000 licenses in two months during its Claude Enterprise rollout. Employees were building as well: 208 of them were actively creating and sharing reusable Claude Skills. One example of a Skill at Jamf is HR's monthly policy review, which flags compliance deadlines across regions. The 208 Skill creators included staff in HR, Legal and Enterprise Transformation.